# Worked Example: A Documentation Research Agent in Claude Managed Agents

A team wants an agent that answers questions from one documentation site, keeps notes between sessions, and runs in a sandbox the team hosts. Features released on August 19, 2026 cover each part.

**Limiting the web tools.** Site restrictions go on a tool's entry in the `configs` array of `agent_toolset_20260401`. An entry is identified by `name`. Here is the array for this agent:

```json
[
  {
    "name": "web_search",
    "allowed_domains": ["docs.example.com"]
  },
  {
    "name": "web_fetch",
    "allowed_domains": ["docs.example.com"],
    "max_content_tokens": 20000
  }
]
```

An agent that should roam widely but avoid particular sites would set `blocked_domains` instead. The `max_content_tokens` field belongs to `web_fetch`, while `web_search` has its own extra field, `user_location`.

Entries may also carry a `type`, which is optional. The team's older requests, whose entries hold just `name`, `enabled`, and `permission_policy`, keep working. In the typed SDKs, each `configs` entry is now a per-tool type.

**Keeping notes.** Sessions in a self-hosted sandbox can attach memory stores. The team runs the Python SDK worker, which downloads every attached store into the sandbox at that store's `mount_path` and syncs the agent's edits back to the store. The TypeScript and Go SDK workers behave the same way.

**Reviewing a run.** After the first session, the team opens the session viewer in the Claude Console. It shows a timeline minimap and a transcript grouped by model request. The Inspector panel adds per-tool statistics, mounted resources, raw events, per-thread activity, and the session's details and cost, which the team reads to see how the tools were used.